**Liver and clotting limits in a drafted trial protocol**

A participant with liver metastases may have AST/ALT liver enzymes up to ≤5 × ULN (upper limit of normal), while the general limit is ≤2.5 × ULN. Total bilirubin is held to ≤1.5 × ULN. Clotting is checked through two measures, aPTT ≤1.5 × ULN and INR ≤1.5, and further organ-specific parameters can join the list where relevant. These hepatic and coagulation thresholds appear in the "Laboratory Values for Inclusion" table described by the clinical-trial-protocol skill in Anthropic's GitHub repository anthropics/healthcare.